**Q: I've been hunting around the Claude Console for a place to add our Google Cloud project for EFS. Wrong spot?**

Linking happens in Anthropic's Verification Portal at portal.anthropic.com. Before clicking anything, confirm which Anthropic organization you're signed in to there, because you can't unlink a project on your own.

For Enterprise Frontier Safeguards (EFS, beta) on Claude models on Google Cloud (Google managed), open **Linked accounts**, click **Link account**, choose **Google Cloud** and type your project ID. The portal then shows gcloud commands. Run them and click **I've granted access**. Finish by selecting **Customer use** and clicking **Verify**. Repeat this for every project you'll use, and keep any project that already serves production traffic out of it, since its requests can be refused during setup.